`requeued` is the `CLAUDE_RUNNER_SPAWN_REASON` value for a Claude Code self-hosted session that was put back in the queue, for example when an Owner selected **Retry** or a blocked session received a new message. It deserves attention when the same session keeps getting it: read the error on that session's `nack session=` lines in the orchestrator log, and if its `spawn-runner` hook exited 0, read the runner's log. The variable requires Claude Code v2.1.318 or later on the orchestrator. Self-hosted environments are in public beta on Team and Enterprise plans.